To have a Claude batch item fail visibly when its conversation history changed ahead of a thinking block, you need it to resolve as `errored`. Left at its default, the item has such blocks dropped, or let through on some models. In Message Batches, on models with preserved thinking, the failing result comes from setting `prefix_mismatch_behavior` to `"error"` (beta header `anthropic-beta: thinking-binding-controls-2026-08-01`), shown here as the JSON fragment inside the item's `params`:

```json
{
  "thinking": {
    "type": "adaptive",
    "block_binding": {"prefix_mismatch_behavior": "error"}
  }
}
```